Retrieving portfolio and workspace information from the Craft.io product management platform is handled by tools whose names begin with `get_`. For a portfolio, Claude has `get_portfolio_fields`, `get_portfolio_item` and `get_portfolio_terminology`. For a workspace, it has `get_workspace_custom_fields` and `get_workspace_terminology`. These five tools come with the Craft.io MCP server, the Model Context Protocol connection listed in the Claude marketplace.